A tech lead at a game studio has collected a long list of impressive-sounding rules from blog posts and wonders which belong in the team's CLAUDE.md, the file that gives Claude Code persistent project context. According to Anthropic's guide "Using CLAUDE.md files" (November 25, 2025), the most effective files solve real problems. They do three things: document the commands typed repeatedly, capture the architectural context that takes ten minutes to explain, and establish workflows that prevent rework. The guide adds that the file should reflect how the team actually develops software, "not theoretical best practices that sound good but don't match reality." He can sort his list on that basis. The build command everyone retypes goes in, and so does the architecture explanation he gives again and again, while a rule the studio never follows stays out.